**Comparison: one prompt through three methods of the Python Messages client**

The same `model` and `messages` values can be handed to three methods of the Anthropic Python SDK, and each serves a different purpose.

`client.messages.count_tokens` answers a question ahead of time: how many input tokens does this prompt have? The returned object holds the figure in `input_tokens`.

```python
messages = [{"role": "user", "content": "Hello, world"}]

count = client.messages.count_tokens(
    model="claude-opus-5-6",
    messages=messages,
)
print(count.input_tokens)  # 10
```

`client.messages.create` makes the request. Afterward, the response's `usage` property shows the exact usage, with both input and output tokens. Its printed form resembles `Usage(input_tokens=25, output_tokens=13)`, although the numbers depend on the request.

```python
message = client.messages.create(
    max_tokens=1024,
    model="claude-opus-5-6",
    messages=messages,
)
print(message.usage)
```

`client.messages.batches.create` submits the prompt for batch processing as one member of an array named `requests`. The keyword arguments of the previous call move, unchanged, into a `params` object, because batch requests use the same parameters as the standard Messages API. Each one is paired with a `custom_id` that identifies it.

```python
client.messages.batches.create(
    requests=[
        {
            "custom_id": "my-first-request",
            "params": {
                "model": "claude-opus-5-6",
                "max_tokens": 1024,
                "messages": messages,
            },
        },
    ]
)
```

A developer who wants a token figure before sending uses the first method, and one who wants the exact usage of a finished request reads `usage` from the second. The third fits a collection of requests that should be submitted together as a Message Batch.